**Q: I'm new to this. How much text can Claude Haiku 5.5 work with at once, and how long can its answer be?**

Those are two separate limits, and both are counted in tokens, the small units into which a model divides text. Anthropic gives Claude Haiku 5.5 a context window of 1M tokens, which is one million; the context window is how much the model can work with in a single request. Its output can run up to 128K tokens. Long prompts cost more: above 100K tokens, the price is $0.50 per million input tokens and $2.50 per million output tokens, compared with $0.10 and $0.50 for prompts under 100K tokens.